**I just started using Granola and I'm not on a Business or Enterprise plan. If I add the Granola plugin to Claude, I assume Claude gets everything, full transcripts included?**

Not transcripts. The Granola plugin gives Claude three kinds of meeting context: notes, AI summaries and full transcripts. The Granola listing in the Claude Marketplace attaches a condition, though: "Transcripts and full meeting history need a Business or Enterprise plan." Without one of those two Granola plans, Claude cannot read your transcripts or reach your full meeting history through the plugin. On either plan, both transcripts and the full history are available to it.